Emergent's second product, after its AI-powered QA testing tool, was an enterprise coding agent. According to Anthropic's case study of the company, that agent topped SWE (software engineering) benchmarks, but enterprise sales cycles slowed feedback to months. Emergent pivoted again in January, this time to consumers, and packaged its agent into a web platform where anyone could start building immediately.